`allowed_domains` and `blocked_domains` are the two domain filters on the `web_search_20250305` tool in the Claude Messages API. Each is an optional array of strings. When `allowed_domains` is provided, results include only the domains it lists. When `blocked_domains` is provided, the domains it lists never appear in results. A tool entry uses one filter or the other, because they cannot be set alongside each other.

```json
{
  "type": "web_search_20250305",
  "name": "web_search",
  "allowed_domains": ["example.com", "example.org"]
}
```